**Uninstalling the Claude app from a Slack workspace**

Uninstalling the Claude app in Slack deletes the same Claude Tag data as disconnecting the workspace, whether or not it was disconnected first, with an exception on Slack Enterprise Grid. That data is the workspace's sessions and transcripts, its channel, workspace and direct-message memory, its channel routines and their published artifacts, its scopes with their instructions and bundle bindings, and the links between members' Slack and Claude accounts.